# Worked example: one Connector Request Block over time

This example follows a single Connector Request Block in a Claude Enterprise organization, as seen through the Claude API's beta Connectors API. Such a block keeps members from asking for one directory connector in claude.ai, and its `created_at` field is an RFC 3339 datetime recording when the block was last set.

**Step 1.** A member asks for a connector, and an administrator denies the Connector Request with `block`. The block now exists. Calling the Set Connector Request Block endpoint would also have created it, and so would an owner declining the connector with a block in claude.ai.

**Step 2.** A script calls Set Connector Request Block for the same connector. A block is already present, so `created_at` keeps its Step 1 value.

**Step 3.** An owner declines the connector with a block again in claude.ai. This time `created_at` moves.

**Step 4.** Months pass. The block is still in place, because blocks do not expire.

**Step 5.** The directory delists the connector. In the block's `directory_connector` object, `description` (the one-line description) and `directory_url` (the listing's page in the connector directory on claude.ai) are now null. The `name` field shows the display name the directory last gave the connector, or null. A null `description` or `directory_url` does not prove delisting, since a listing that gives no description or has no page yet also returns null there.

**Step 6.** The administrator removes the block with the Delete Connector Request Block endpoint. Two other actions remove a block as well: approving the connector's Connector Request, and an owner enabling the connector in claude.ai.